**For the follow-up turn, does passing `previous_message_id` mean I can skip resending the history?**

Keep sending it. In cache diagnostics on the Claude API, `previous_message_id` names the earlier response whose request is compared with this one to locate prompt cache misses. A second-turn call in the Python SDK reuses the first turn's `model`, `system` and `cache_control`, then sends the original user message, the assistant reply and the new message. Below, `r1` is the first response (itself sent with `diagnostics`), and `client` and `SYSTEM` are the ones that call used.

```python
r2 = client.beta.messages.create(
    model="claude-opus-5-6",
    max_tokens=1024,
    cache_control={"type": "ephemeral"},
    system=SYSTEM,
    messages=[
        {"role": "user", "content": "Summarize section 1."},
        {"role": "assistant", "content": r1.content},
        {"role": "user", "content": "Now summarize section 2."},
    ],
    diagnostics={"previous_message_id": r1.id},
)
```